**Our wrapper library might pass two credentials, or none**

*I maintain an internal Python helper for Claude Models on Google Cloud (Anthropic managed). Some callers give it a token function, some a Google credentials object, a few give both, and most give nothing. What happens in each case?*

The SDK client goes down a fixed list and uses the first credential it finds:

1. `token_provider`, a function that returns an access token
2. `credentials`, a Google credentials object
3. Application Default Credentials (ADC), Google's standard credential lookup

Callers who pass both get the token provider, as it is checked first. Callers who pass neither get ADC:

```python
from anthropic import AnthropicGoogleCloud

client = AnthropicGoogleCloud()  # falls back to ADC
```

Both options are passed when the client is created. The Go SDK lacks the second option.